**Q: I administer Claude Code through managed settings. At which plugin operations do our marketplace restrictions get checked?**

Claude Code 2.1.117, released on April 22, 2026, began enforcing two managed-settings keys for plugin marketplaces, `blockedMarketplaces` and `strictKnownMarketplaces`, on four operations:

- plugin install
- plugin update
- refresh
- autoupdate

Enforcement therefore reached automatic updates as well as the installs and updates that a developer starts. A related security change followed in Claude Code 2.1.119 (April 23, 2026), which made `blockedMarketplaces` correctly enforce its `hostPattern` and `pathPattern` entries. Developers can confirm their installed version with `claude --version`.